The proxy in a Claude Enterprise MCP tunnel is the component in the organization's network that decrypts requests from Anthropic and forwards them to MCP servers. It doesn't authenticate its caller. As a result, any process able to reach the proxy can reach the MCP servers behind it, and that includes callers inside the organization's own network. The tunnel's TLS session doesn't prevent this threat, and each MCP server should require OAuth.